**A surveyor who works for two divisions**

A mining group keeps separate Claude Enterprise organizations for exploration and for processing. After a surveyor's laptop vanishes, the exploration developer signs him out, yet an app connected through the processing division keeps its access.

One call to the Admin API's beta endpoint `POST /v1/organizations/users/{user_id}/sign_out` ends only the OAuth tokens (app sign-in credentials) issued for the organization that sent it. To end the rest, the developer sends the request in every organization, each time with that organization's own `write:members` key, which its primary owner creates. The surveyor's `id` is identical across organizations, so the same Python SDK call runs once per key:

```python
client = anthropic.Anthropic()

user = client.beta.organization.users.sign_out("user_01AbCdEfGhIjKlMnOpQrSt")
```

Tokens issued to his account, and not to any organization, keep working regardless.